**Why is `scheduled_task_trigger` null on every row when I list remote sessions with the Compliance API?**

The field is always null on the list endpoint, `GET /v1/compliance/apps/sessions/remote`, so nothing is wrong with your request. It is set only on sessions returned as the user's chat, and it is also null when the trigger is not known.

Where it is populated, `scheduled_task_trigger` says what started the scheduled task's run that created the session: `scheduled` for the task's own schedule, `github_event` for a GitHub event, `api` for a call to the task's endpoint, or `on_demand` for a request to run it now. More values may be added, so code that reads the field should tolerate others.